An IP specialist at an outdoor apparel company finishes a first look at a proposed name and is unsure which lawyer should receive it. The memo from `/ip-legal:clearance`, part of the ip-legal plugin in Anthropic's claude-for-legal repository, handles this under Recommended next steps. After specific steps such as "Full professional search across USPTO, state registries, common law sources, EUIPO, and UK IPO before adoption", it includes a routing line pointing to the trademark outside counsel or in-house IP counsel named in the practice profile. That profile is the file at this path:

```
~/.claude/plugins/config/claude-for-legal/ip-legal/CLAUDE.md
```

The profile is written by the plugin's cold-start interview. If it still contains `[PLACEHOLDER]`, the clearance skill stops and directs the user to `/ip-legal:cold-start-interview`.